Camera and microphone access for a Zoom integration is handled differently on the two mobile platforms: Android calls for runtime permissions, whereas iOS calls for entitlements. Each platform has one further quirk. Background audio on iOS needs special configuration, and Android projects may need ProGuard rules. These points are drawn from "Known Limitations & Quirks", a reference in the partner-built Zoom plugin in Anthropic's knowledge-work-plugins GitHub repository.